Each tile in the gallery strip of the partner-built Zoom plugin's Windows Custom UI example (Anthropic's knowledge-work-plugins repository) shows one particular participant. A tile is tied to a person with `Subscribe(userId)`, set to 360p with `SetResolution(VideoRenderResolution_360p)`, displayed with `Show()` and placed with `SetPos(r)`. In the Zoom Meeting SDK for Windows, such a tile comes from requesting a `VideoRenderElement_NORMAL` element and casting it to `INormalVideoRenderElement*`:

```cpp
err = pVideoContainer->CreateVideoElement(&pNormElement, VideoRenderElement_NORMAL);
INormalVideoRenderElement* pNormal =
    dynamic_cast<INormalVideoRenderElement*>(pNormElement);
```